Fatima is rewording the rubrics for her translation plugin and re-running the suite after each edit. She doesn't yet care how Claude does without the plugin, and she is paying for those runs anyway.

Passing `--ablation none` to Claude Code's `claude plugin eval` (v2.1.269 or later) skips them. Every case then runs only the with-arm, the runs with the plugin loaded, which halves the cost:

```bash
claude plugin eval . --ablation none
```

The results have no `W/OUT` score and no `Δ`, the difference between scores with and without the plugin.

One side effect matters when she compares numbers. A two-arm run excludes certain graders from the score, such as a check that the skill was invoked, while `--ablation none` excludes nothing. The same suite can therefore show a different absolute score in the two modes.